A director who sits on two boards notices that one company's meeting records run for pages about the debate while the other's barely mention it. He asks the second company's secretary whether something is missing.

The difference may be one of format. The board-minutes skill in the corporate-legal plugin of Anthropic's claude-for-legal repository describes both styles. Long-form narrative minutes summarise the substance of the discussion: what questions were raised, what information was presented and what factors the board considered. They do not quote individuals unless the specific attribution matters legally.

Action minutes are much leaner. They note only what was presented and what action was taken, with no discussion content beyond "the board discussed the matter." The skill has Claude follow whichever format the company's seed documents use, so a company with action-style seed minutes receives the short version.